A developer who wants an approval step before a custom tool runs in Claude Managed Agents has to ask for it on that tool. Custom tools skip approval unless they carry their own permission policy, so check each one whose calls should be reviewed. In C#, the setting is the `PermissionPolicy` property on the tool's `BetaManagedAgentsCustomToolParams` object, one of the SDK's beta types.